**Q: Do I need to switch to Poptin to use the Email List Growth - Automations.app plugin?**

No. Poptin is optional. The plugin's listing in the Claude marketplace on claude.com puts it this way: "Use your existing email marketing tools or optionally try Poptin." If you already run your newsletter with an email marketing tool, you can keep it and use the plugin's 16 list-growth skills alongside it. Trying Poptin is offered as an alternative you may choose, and the listing does not make it a condition of using the plugin.